One analyst covers both a retail chain and a subscription software firm. The retailer talks about stores, the software firm talks about revenue per user, and she wonders whether a single report format can handle both.

The earnings-analysis skill's report template in Anthropic's anthropics/financial-services repository leaves the choice open. Its one-page Business Metrics section covers whatever metrics the company emphasizes, such as customer count, ARPU (average revenue per user), units or store count. The page compares them to expectations and discusses trends and outlook.

The Key Operating Metrics table has generic rows. It shows four quarters, the year-over-year change, the firm's estimate and the variance, and it cites company reports:

```
                        Q[X-3]  Q[X-2]  Q[X-1]  Q[X]    YoY Chg  Our Est  Var
[Metric 1]              XXX     XXX     XXX     XXX     +X%      XXX      +X%
```